`client.user_profiles` is the part of the Anthropic Python SDK that works with user profiles. Its `create(**params)` method makes a new profile with POST /v1/user_profiles. Its `retrieve(user_profile_id)` method reads one with GET /v1/user_profiles/{user_profile_id}, and `update(user_profile_id, **params)` modifies one with a POST to that same ID path. Each of the three methods returns a `UserProfile`. In the code, `client` is the SDK client and `params` is a dictionary of request parameters.

```python
profile = client.user_profiles.create(**params)
profile = client.user_profiles.retrieve(user_profile_id)
profile = client.user_profiles.update(user_profile_id, **params)
```